**Our platform team is tired of clicking through individual spend limits in Claude Enterprise. Can we script them, and the group limits too?**

You can script the individual ones. The Spend Limits API, part of the Claude Enterprise Admin API (in public beta), sets per-member overrides programmatically. An override is a single member's own limit, above or below their group's number, and the API saves your platform team from setting each one by hand.

Group caps are different. These per-member limits, inherited by everyone in a group, stay in your organization settings, so you manage them there. If your list of overrides keeps growing even with automation, consider giving those members their own group.